An endpoint administrator at a retail chain has been emailing a download link to each new developer and hoping that they install Claude Desktop correctly. With a mixed fleet of Macs and Windows PCs, he'd like to push the app out centrally.

Claude Desktop can be distributed through enterprise deployment tools, with one package per platform:

- On macOS, he deploys the `.pkg` installer through the company's mobile device management (MDM) tool. The steps are in "Deploy Claude Desktop for macOS" at https://support.claude.com/en/articles/12611117-deploy-claude-desktop-for-macos.
- On Windows, he deploys the MSIX package. "Deploy Claude Desktop for Windows" at https://support.claude.com/en/articles/12622703-deploy-claude-desktop-for-windows covers the enterprise options, silent installation among them.

The firewall also has to allow the Anthropic hosts from which Claude Desktop loads its application code and user content.